**How to run `srt-proxy` for development and tests**

`srt-proxy` (or `srt proxy`) runs the HTTP proxy of Anthropic's Sandbox Runtime alone, with no sandboxed child; an embedding host runs the workload in a VM, container or other sandbox and aims its traffic at the proxy.

1. **Check the build.** Run `srt-proxy --version`. It writes `srt-proxy <version>` as one line on stdout and exits 0. Wherever the flag appears among the arguments, nothing else happens: other flags go unread and unchecked, and no descriptor is opened or address bound. The spelling `srt proxy --version` is handled by `srt`, which prints just the version.

2. **Check the runtime.** Use Node 22.12 or later, or Bun 1.4 or later; `--parent-proxy` raises the Bun requirement to 1.4.4. An earlier Bun cannot accept a handed listening socket or terminate TLS in-process. With `--ca-fd` it exits with code 2 after printing `srt proxy: tlsTerminate needs Node, or Bun 1.4 or later (this is Bun <version>)`. Without that flag, on a loopback `--listen`, it serves plain HTTP and refuses all CONNECT requests.

3. **Bind a loopback address.** Replace `--listen-fd` with `--listen <host:port>`, using `127.0.0.0/8`, `[::1]` or `localhost`. Start-up rejects anything else, the empty host `:PORT` included, unless you add `--listen-any-interface`. The listener performs no authentication, so that flag opens the proxy to whatever can reach the port, and stderr shows a warning. It changes nothing for `--listen-fd`, since the host owns that socket.

4. **Turn on diagnostics.** Add `--debug` for logs on stderr. If your host cannot read another process's memory use, set `SRT_PROXY_REPORT_RSS_MS` to a positive integer N. The proxy then prints its resident set size to stderr as `srt-proxy rss <bytes>` every N milliseconds.